**Q: Someone told me Crunched, the AI Excel analyst built on Claude, was started by people who worked at McKinsey. Is that right?**

Yes. Philip Borge, the CEO and co-founder, and co-founder Michael Sakowski built Crunched after spending 10,000+ hours in Excel at McKinsey's private equity practice. They ran into the problems that the product now targets. "Excel modeling is too slow and too error-prone," Borge said in Anthropic's case study on the company. "We were solving our own problem, and we knew millions of other finance and consulting professionals faced the same challenges." Crunched's backers include First Round Capital, Y Combinator, 20VC and others.